A developer at an advertising agency is building a forecast sheet for Claude Enterprise costs. The ten-person copywriting team has a group limit of $500, so she modeled it as a shared pot that everyone draws down, with a warning when the team's total nears $500.

That model is wrong. In the Spend Limits API's hierarchy, a group spend limit is a per-member default and is not a pooled group budget. Each member who inherits it is gated against their own spend. Every copywriter inheriting the limit has an individual $500, and one heavy user does not shrink a colleague's allowance.

Her warning should compare people one at a time. `GET /v1/organizations/spend_limits/effective` gives each member's resolved limit and period-to-date spend, and a `source` of `rbac_group` marks the members whose limit comes from a group.